A high school teacher who coaches a competition math club hands a hard proof problem to an automated solver, and after a quarter of an hour it comes back unsolved. She wonders whether the problem is simply beyond the tool.

The math-olympiad skill, the Math Olympiad Solver in the math-olympiad plugin of the anthropics/claude-plugins-official repository, does not treat that result as final. Its standard workflow is tight-budget: 8 solvers, about 15 minutes, and pure reasoning with no tools. When that workflow abstains, meaning it declines to claim a solution, the skill falls back to what it calls deep mode. The skill's reasoning is that the problem "may need more time, not more capability." So the first pass running out does not settle the question, and a slower second attempt follows.